**Q: I'm going through what the SlickTrip plugin exposes to Claude. Which tools deal with flights and seats?**

SlickTrip, the travel-price plugin in the Claude marketplace, lists these among its tools for flights and seats: `search_flights`, `search_return_flights`, `track_flight`, `price_calendar`, `add_flight_bucket_list`, `flight_lookup`, `route_airlines`, `seat_availability`, `track_seats` and `booking_options`. The plugin's flight features include searching with live prices, viewing a route's cheapest days on a calendar, checking which seats remain open on a specific flight, and setting alerts on fares or seats. SlickTrip does not sell tickets. It lists current sellers and hands you to their checkout.